Moving a Claude workspace off your own bucket changes more than where data is written: it also ends the workspace's place in the offering that depends on that bucket. A workspace on Anthropic-managed storage, for example, has encrypted copies of its prompts and responses stored by Anthropic and is outside the offering. The offering in question is Enterprise Frontier Safeguards (EFS, in beta), which a workspace cannot keep without customer-owned storage.